**`cannot_invite_emails_with_unverified_domains` (Claude API Invites error)**

`cannot_invite_emails_with_unverified_domains` is an HTTP 400 error code of the Claude API's organization Invites resource. It means that the domain of the email address is not one of the verified domains of the organization's parent organization. The verified domains in question are those of the parent organization, the one above the organization that the invite is for.

```
error_code: "cannot_invite_emails_with_unverified_domains"
```